The **Appearance** tab of a Linked billing (beta) OAuth app in the Claude Console is where the developer enters the product's homepage and clicks **Save changes**. The app's logo must be a square PNG or JPEG file, 256 to 2,048 pixels a side and at most 2 MB, and it saves as soon as it is uploaded. If no logo is provided, customers see the app's initials.